Clearing `grant_required` from the Admin API's External Storage attach request (customer-owned storage, Enterprise Frontier Safeguards beta, or EFS) begins inside your organization: check that an Organization Admin has accepted the EFS and Enterprise Data Controls terms. After that, ask your Anthropic account team to have the workspace approved, and send the request again. A fresh approval can take a short while to reach the API. If the code appears right after approval, retry, and go back to the account team only when it keeps happening.